Developers whose Zoom Video SDK for Web code fails at a `renderVideo()` call should switch to `attachVideo()`, which returns a VideoPlayer element to append to the DOM. The older call is deprecated. Both points are made by the video-sdk/web skill in the Zoom plugin for Claude, a partner-built plugin in anthropics/knowledge-work-plugins, which states the rule as "Use attachVideo() NOT renderVideo()".